Verifiable React is phase 3 of "How We Claude Code", a workshop sample in Anthropic's GitHub repository anthropics/cwc-workshops, and it lives in the folder `how-we-claude-code/phase-3-verify`. It is a small todo app built with Vite and React. One idea shapes its design: every piece of the app should be trivially verifiable by an AI agent at runtime, not just by a human reading code or by a test suite running offline. The workshop sample is not maintained and does not accept contributions.